Transcription settings for a Zoom batch job are given through seven subfields: `language`, `word_time_offsets`, `channel_separation`, `diarization`, `profanity_filter`, `output_format` and `segmentation_mode`. A developer places them in the `config` object when submitting the job with `POST /aiservices/scribe/jobs`, the batch submission endpoint of Zoom AI Services Scribe. This list comes from the scribe skill's API reference in the Zoom plugin, a partner-built plugin in Anthropic's knowledge-work-plugins repository.